**We'd like our TypeScript agent to double its token budget whenever a reply is truncated, up to a cap. How would that look with Claude's tool runner?**

Watch for the `max_tokens` stop reason, which marks a truncated response, and raise the budget with `setMessagesParams()`. In the beta tool runner of Claude's TypeScript SDK, that call flags state as modified, so the truncated message isn't appended and the next iteration retries the same turn:

```typescript
const MAX_TOKEN_CEILING = 8192;

for await (const message of runner) {
  if (message.stop_reason === "max_tokens") {
    const current = runner.params.max_tokens;
    if (current >= MAX_TOKEN_CEILING) {
      break;
    }
    const doubled = Math.min(current * 2, MAX_TOKEN_CEILING);
    runner.setMessagesParams((params) => ({ ...params, max_tokens: doubled }));
  }
}
```

The ceiling is yours to choose, and 8192 is only an example. On other stop reasons this code leaves state untouched, so automatic appending carries on.